During code review on a board-game rules helper, one developer adds quoted rulebook passages to each answer. The release-note template has a line for the data-retention status of any API feature that a change uses, and the developer isn't sure what to write there.

The feature is citations on the Claude API, which returns the exact passages from provided documents that support each of Claude's claims. It is switched on with `citations.enabled=true` on each document block. Citations is eligible for zero data retention, abbreviated ZDR. The eligibility carries a condition: restrictions apply to Covered Models. An accurate entry therefore has both halves, such as "ZDR eligible; restrictions apply to Covered Models." Before treating the eligibility as unconditional for the rules helper, the developer should check whether the model that the app calls is a Covered Model.